Aiko, a graphic designer who codes occasionally, touches her Hostinger hosting perhaps once a month and forgets tool syntax between sessions. Before linking Claude Code to that account, she asks which commands she will have to learn.

According to its Claude marketplace listing, the Hostinger Connector plugin has no commands to memorize. The user describes what they want, and Claude picks the right tool or deployment skill. The listing suggests these prompts to try:

- "deploy my static site to Hostinger"
- "deploy this Next.js app to example.com"
- "create an A record pointing example.com to 1.2.3.4"
- "show VPS metrics for the last 24 hours"

These examples span two kinds of deployment, a DNS change and server monitoring. For her portfolio, a static site, Aiko can type the first one as written.